Setting up a C# program that both uploads a PDF and sends it to Claude in a message begins with its imports and a client. Three .NET namespaces come first, followed by four from the Anthropic SDK (12.41.0 or later for the Claude Files API with no beta header):

```csharp
using System;
using System.Collections.Generic;
using System.IO;
using Anthropic;
using Anthropic.Core;
using Anthropic.Models.Files;
using Anthropic.Models.Messages;

AnthropicClient client = new();
```

The last line builds the `AnthropicClient` that exposes `client.Files` and `client.Messages`. The Files API types are found in `Anthropic.Models.Files`.